Nadia owns an air-conditioning repair shop and needs a headline for a seasonal promotion. She offers a fixed-price tune-up but has never promised same-day visits or a guarantee.

When drafting ads, the ad-manager skill in Anthropic's Small Business plugin tells Claude to include only what the owner actually offers. Ad copy is a public promise the owner is legally responsible for, so an invented guarantee or price is, in the skill's words, "a liability, not a creative flourish." Its examples contrast a bad headline with a good one:

```
Headline: 100% Satisfaction Guaranteed — Same-Day Service, Always
```

```
Headline: USD 89 AC Tune-Up Before the First Hot Week
```

The first makes two claims the owner never stated; the second sticks to a real offer. If a stronger claim would help Nadia's ad, the skill says to ask her whether it is true rather than writing it and hoping.